Before sending long transcripts to Claude, a podcast tooling developer checks their size with a `POST /v1/messages/count_tokens` request. He wants to know how much time that check adds, and whether the time passes inside the Claude API or outside it.

OpenTelemetry tracing covers this call from both ends. The Anthropic SDK and the Claude API each emit a span named `anthropic.messages.count_tokens` for these requests, with the same kind and parent as `anthropic.messages.create`. As request spans, the SDK's has the kind `CLIENT` and the API's has the kind `SERVER`.

With tracing set up for both the SDK and the API, the tree is short. The SDK span's child is the API span for that request, and the API span has no children. He can compare the two durations, and an empty space under the API span is expected.